Priya, a platform engineer, wants her company's Claude sessions to read build artifacts from S3 without anyone pasting an access key. She plans to allow a long list of AWS services at once to avoid follow-up tickets.

Claude Code's self-hosted Agent Proxy fits the first half of her plan. It can have its own AWS or Google Cloud identity, which sessions use through an entry with `identity: aws_credentials` or `identity: gcp_access_token`. The entry's `allowed_hosts` field lists where those calls may go.

The long list is the risky half. Calls through such an entry run as the proxy's own cloud identity, so sessions could read the proxy's cloud secrets or get cloud credentials that work outside the proxy. Priya therefore keeps secret and key stores, identity services, AWS CloudFormation, services that run commands as the caller, and shared hosts out of `allowed_hosts`.